**Does the Delete project response tell me which chats were hit?**

*Experienced with the Compliance API, but the new projects experience in Claude Enterprise is unfamiliar. I'd like to log affected chats from the response.*

The response does not name them, so there is nothing to log from it. For a project in the new projects experience, Delete project can affect two kinds of chats: chats of an upgraded classic project, and chats opened from a Cowork session. Filtering by project won't reliably find them either, since they can sit in any project or in none. Before deleting, call List chats with the project owner's ID in `user_ids[]` and no `project_ids[]`, and export what you must keep.